How can you tell from a terminal that an AWS account may now opt in to zero data retention (ZDR) for your customers' Claude traffic on Amazon Bedrock? Look for the status `eligible`. Expect a possible delay of a few minutes between accepting Anthropic's terms and Anthropic approving the account; past one hour, your Anthropic account team is the contact. The command that displays the status is `aws bedrock get-trusted-access-program`:

```bash
aws bedrock get-trusted-access-program \
  --program-identifier anthropic-zdr-platform \
  --region us-east-1
```